The next billing date for a Claude Pro plan is reset when the plan is switched from monthly to annual billing. It is set to one year from the date of the switch. The starting point is the day the subscriber makes the change, since the billing period becomes annual immediately, and not the day on which the monthly period would have ended.